Priya runs a study app for computer science students. Now and then a question such as "How do I prevent buffer overflows in C?" produces no useful answer, and her code has no reliable way to tell a decline from a normal reply. She has been searching the reply text for apologetic phrases.

The Claude API marks these cases directly. Under its refusals and fallback feature, a request that the model declines comes back with `stop_reason: "refusal"`. One field check in the Python SDK replaces the phrase matching:

```python
if response.stop_reason == "refusal":
    print("Declined by", response.model)
```

A decline from one model is often not final, since a different model can usually answer the identical request. Priya's app can therefore treat `refusal` as the signal to resend the student's question to a second model.